**A colleague told me that it matters which registry address I install the Anthropic Terraform provider from, because of credentials. Is that right?**

Your colleague is right. The only official source address for the Anthropic Terraform provider is `anthropics/anthropic`. A provider runs with access to your Anthropic credentials, so one installed from any other address could read them. Check that your configuration uses this value:

```terraform
source = "anthropics/anthropic"
```

Then run:

```shell
terraform init
```

For any configuration that uses that source address, `terraform init` installs the provider from the Terraform Registry. The provider, which is in public beta, manages an Anthropic organization and its Claude Managed Agents resources as code.